# The OrganizationInvite object in the Claude API

An `OrganizationInvite` is the record that the Claude API returns after `POST /v1/organizations/invites` invites someone to an organization by email. It describes who was invited, in what role, by whom, and where the invite stands.

The identifying fields are `id`, `email` and `type`, and `type` never varies from `"invite"`. Time is recorded in RFC 3339 strings: `invited_at` for creation, `expires_at` for expiry and `accepted_at` for acceptance, the last of which may be null. In Claude Enterprise organizations, `rbac_group_ids` lists the RBAC (role-based access control) groups to assign on acceptance, and it is an empty array when there are none.

The state of the invite lives in `status`, which takes one of four values: `pending`, `accepted`, `expired` or `deleted`.

The `role` field has the type `OrganizationRole`. Its values are `admin`, `billing`, `claude_code_user`, `developer`, `managed`, `membership_admin`, `owner`, `primary_owner` and `user`. That list is longer than the five roles that a create request can name, so a parser for responses should be built on all nine.

The sender appears in `created_by`, whose shape depends on its own `type`:

| `type` | Sender | Other field |
|---|---|---|
| `user_actor` | a user | `user_id` |
| `service_account_actor` | a service account | `service_account_id` |
| `admin_api_key_actor` | an Admin API key | `admin_api_key_id` |
| `api_actor` | an API key | `api_key_id` |
| `anthropic_actor` | Anthropic staff | `email_address` |

For `anthropic_actor`, `email_address` is always null because Anthropic staff aren't named. The whole `created_by` value is null when the sender isn't recorded.